**The `url_not_allowed` error code in Managed Agents**

`url_not_allowed` is the error code that a `web_fetch` call produces in Claude Managed Agents (beta header `managed-agents-2026-04-01`) when the tool's domain list, `allowed_domains` or `blocked_domains`, does not allow the requested URL. The agent receives an error result. On the `agent.tool_result` event, `is_error: true` is set and the content names the code. `web_search` treats its own domain list differently: results that the list does not allow are omitted.